The fare calculator for a ferry company's Java booking site already exists, and the developer wants Claude to call it with a route and a passenger count that arrive as ordinary typed fields.

The tool runner in the Claude Java SDK, a beta helper that runs tools when Claude calls them, supports this through `com.anthropic.helpers.BetaRunnableTool`. Its `of` method takes two things: a class describing the input, and a lambda that runs on each call. The SDK parses Claude's input and hands the lambda an instance of that class.

```java
@JsonClassDescription("Quote a ferry fare")
static class QuoteFare {
    @JsonPropertyDescription("Route name")
    public String route;

    @JsonPropertyDescription("Number of passengers")
    public double passengers;
}

BetaRunnableTool quoteFare = BetaRunnableTool.of(
    QuoteFare.class,
    input -> BetaToolResultBlockParam.Content.ofString(
        input.route + ": " + (input.passengers * 12)));
```

A `GetWeather` class works the same way, with the lambda reading `input.location` and `input.unit`.